Artifact links in a Claude data export open only for someone signed in with an active Claude account that has access to the artifact. If the artifact is no longer available, its link won't open. A link is not a saved copy: to keep one, the user opens the artifact and then exports or downloads it, if that option is available.